**Incident review: Monday-morning 429s after a quiet weekend on the Claude API**

*What happened.* A ticket-summarizing service calls Claude Haiku 5.5 through the Messages API. It sent almost nothing over the weekend. On Monday a scheduler released the whole backlog within a few seconds, and many requests failed with HTTP 429. Usage was still below the organization's input tokens per minute (ITPM) and output tokens per minute (OTPM) limits.

*Cause.* The service hit a ramp limit, which restricts how fast an organization's token usage on a model can grow. A sharp increase can trigger it below the rate limits, and a burst inside a few seconds can count as a sharp increase. The ramp limit also falls after a stretch of lower usage, so Friday's headroom was gone. It has a floor, called the starting amount, that holds even when the model has been idle.

*Why diagnosis was slow.* Our logs kept only the error type, `rate_limit_error`, which ramp limits and ordinary rate limits share. On the Messages API, the distinguishing value is `ramp_limit_exceeded` in `error.details.error_code`. We also discarded the message text, which usually gives the current ramp limit, the step (how far usage may exceed its recent per-minute peak), and the rate limit.

*Actions.*

1. Log `error.details.error_code` and the full message.
2. Before a retry, wait at least the seconds given in `retry-after`.
3. After a ramp 429, hold a rate at which requests succeed, then add no more than one step per minute.
4. Start the Monday job slowly and space its requests evenly.
5. Keep the step and starting amount out of hard-coded constants, because both vary by model and can change.